**In which Anthropic SDKs does forwarding a request from middleware need more than the request itself?**

Two of them: C# and Java. The forwarding call is the one a middleware makes to pass the request to the next handler, and in those languages it carries a second argument. C# writes `next(request, cancellationToken)`, and Java writes `nextClient.execute(request, requestOptions)`.

The remaining six SDKs take the request alone:

- Python: `call_next(request)`
- TypeScript: `next(request)`
- Go: `next(req)`
- PHP: `$next($request)`
- Ruby: `call_next.call(request)`
- Rust: `next.run(request)`

Whatever the spelling, the meaning is shared. Code placed before the call runs on the way out, code placed after it runs on the way back, and the middleware returns the call's response or a replacement.